**Compaction block has `content: null`**

*Claude beta Messages API. Got a `compaction` block with null content. My serializer converts nulls to `""`. Problem?*

Yes, that conversion is a problem, because an empty string is not allowed as the `content` of a `compaction` block. Normally the field holds a summary of previously compacted content. When it is null, the block represents a failed compaction, and the server treats such a block as a no-op.

Leave the null intact when the block goes back in a request:

```json
{"type": "compaction", "content": null}
```

Configure the serializer to preserve null for this field. Null and `""` are handled differently here: the first is a valid value that signals failure, and the second is disallowed.